**How Claude reads background task output after 2.1.277**

To see what a background task produced, Claude in Claude Code began opening the task's output file with Read as of version 2.1.277 (September 18, 2026). Anyone who still set `TASK_MAX_OUTPUT_LENGTH` or `taskOutputMaxChars` got no result from either one after that release. These changes came from the removal of a deprecated tool, TaskOutput.